**Claude Platform 101: how the course is laid out**

Claude Platform 101 is a course on Claude Academy. Its lessons fall under five headings, in this order: "What is the Claude Platform?", "Teaching your agent", "Extending your agent", "Managed Agents" and "Building with Claude Code". A quiz follows the lessons.

The first heading, "What is the Claude Platform?", is also the title of the first lesson beneath it. Two more lessons complete this opening part: "Your first API call" and "Choosing the right model". A learner who works through the course in order therefore meets the platform introduction, the first call and the model choice before reaching any of the headings about agents.

The second part, "Teaching your agent", also holds three lessons. They are "The agent loop explained", "What is tool use?" and "What is thinking?". A lesson on built-in tools exists as well, but it belongs to the later part "Extending your agent" rather than to this one.

At the other end of the course, the final lesson is "Building with Claude Code", which shares its name with its heading. After it comes the only quiz in Claude Platform 101, which takes about 3 minutes, and the quiz leads on to a completion badge.